Teams that want to manage, secure and govern their software supply chain from inside Claude Code can connect it to the JFrog Platform. That connection is also intended to supply agents with context for building software that is secure and compliant. The tool that makes this link is the official JFrog plugin, which appears in the Claude plugin marketplace with JFrog named as its maker.